A developer at a game studio is writing a script that matches Terraform data about Claude's Slack settings against a spreadsheet of Slack's own channel and workspace codes. He needs the field names and the letters each value begins with.

The `anthropic_beta_claude_tag_slack_workspace` resource in the Anthropic Terraform provider (public beta) reports under `sources` the settings level a setting comes from. The nested `slack_grid_channel.slack` block, which describes a channel under another workspace, has two read-only strings. `channel_id` is Slack's identifier for the channel and starts with `C` or `G`, such as `C0456EFGH`. `workspace_id` is Slack's identifier for the workspace the channel is in and starts with `T`, such as `T0123ABCD`.

```
sources.enabled.slack_grid_channel.slack.channel_id
sources.enabled.slack_grid_channel.slack.workspace_id
```

His script should accept both `C` and `G` as a channel's first letter. The same pair exists under `sources.environment_id` and `sources.guest_policy`.